A general counsel reviewing her department's tooling asks why the gap tracker stops for approval before each Slack message. Sending a reminder seems harmless compared with drafting legal analysis.

The gap-surfacer skill in the regulatory-legal plugin of Anthropic's claude-for-legal repository gives its reasoning directly. It calls auto-send without confirmation "the most irreversible action in this plugin." Two things combine in such a send. The content is material that the plugin's own footer says may be wrong, and the recipients have no way to check it. The skill concludes that this combination "does not get to skip review." In practice, Claude is told to preview every message with its recipients and wait for an explicit yes, including for batches, recurring reminders and messages that were sent before.